On the last afternoon before a deadline, a reviewer for a language-tutoring service saves his findings about flagged messages to the company's bucket. The developer who built the review workflow worries that Anthropic won't see the file until tomorrow and will treat it as late.

Under Enterprise Frontier Safeguards (in beta), the time of writing decides this. A Safety Case is Anthropic's request that a team investigate a set of messages, and the team has 7 calendar days to respond. One way is a response file, which goes at `review-responses/<case_id>.json` in Amazon S3. Anthropic checks that prefix on a schedule, so it may read the file after day seven. A valid file written inside the 7 calendar days still counts.

Validity is the part to guard. The developer should check the file before saving, for example that it includes `schema_version`, `case_id`, `submitted_at`, and `determination`.